More companies analyzed, more frequent analysis and better quality were the three gains for analysts that Anthropic's financial services guide to building autonomous AI agents lists among the first-year results of one Claude deployment. Use spread across the whole organization, where staff applied Claude to complex financial analysis, coding and personal productivity. The deployment was at Norwegian Bank Investment Management (NBIM), which manages Norway's sovereign wealth fund.